**Q: I'm a first-year grad student and I mostly want help finding papers and preprints. Which search tools come with Anthropic's Bio-Research plugin, and is Google Scholar one of them?**

Three servers come included for that job: PubMed, bioRxiv and Consensus. They make up the Literature category of the Bio-Research plugin in the anthropics/knowledge-work-plugins repository, and plugin files refer to the category with the placeholder `~~literature`, which stands for whichever literature tool you connect. Google Scholar is not among the included servers. The plugin's CONNECTORS.md lists it, together with Semantic Scholar, under other options for the category. Because the plugin describes workflows by category instead of by product, any literature source with an MCP server can fill the `~~literature` role.